Guest Mode is the Zoom Apps feature that the Zoom plugin's `zoom-apps-sdk` skill points to for guest or anonymous access. It has three authorization states and is documented in `examples/guest-mode.md`, which covers the path from unauthenticated to authorized. The skill pairs it with the `promptAuthorize` flow from In-Client OAuth, the authorization approach that keeps the user inside Zoom, described in `examples/in-client-oauth.md`.